# Reading a single user interview

An interview note mixes several kinds of evidence, and the synthesize-research skill in Anthropic's product-management plugin tells Claude to identify four of them in each interview: observations, direct quotes, behaviors versus stated preferences, and signals of intensity.

Observations cover what the participant described doing, experiencing or feeling. Claude is to separate behaviors, which are what people do, from attitudes, which are what they think or feel. It should record the context as well: when, where, with whom and how often. Workarounds get flagged, because in the skill's words they are "unmet needs in disguise."

Direct quotes are verbatim statements that illustrate a point powerfully. The skill favors quotes that are specific and vivid over generic ones, and it attributes them to a participant type rather than a name, as in "Enterprise admin, 200-person team" instead of "Sarah". A quote counts as evidence and not as a finding. The finding is the researcher's interpretation of what the quote means.

The third element rests on the claim that what people do often differs from what they say they want. For that reason the skill ranks behavioral observations above stated preferences as evidence. When a participant says "I want feature X" but their workflow shows they never use similar features, Claude should note the contradiction and look for revealed preferences, those shown through actual behavior.

Intensity, finally, measures how much an issue matters to the participant. The skill lists four signals: emotional language such as frustration, excitement or resignation; how often the issue is encountered; how much effort goes into working around it; and the impact, meaning the consequence when things go wrong.